"If we leave this cloud next year, do we lose the model?" The question comes from the technical lead of a bike-share app, who wants Claude Haiku 5.5 to categorize damage reports while management is still negotiating with several vendors.

The choice of vendor need not block the choice of model. When Claude Haiku 5.5 (`claude-haiku-5-5` is its model ID) launched on October 7, 2026, it was available in five places:

- the Claude API
- Claude in Amazon Bedrock
- Claude Platform on AWS
- Claude Models on Google Cloud (Google managed)
- Claude in Microsoft Foundry

Two of these run through Amazon and are listed as separate offerings. The Google Cloud offering named at launch was the Google managed one. The lead can match the shortlisted vendors against these five and build on whichever is chosen.